At a veterinary clinic, an old scheduling program has no way to import data, so appointment notes must be entered through the keyboard. Aiko, the contractor automating the job, needs to know how a piece of text to enter reaches her code.

The Claude API beta Messages reference defines a `type` tool within the computer toolset. It types a string of text on the keyboard. Its input type is `BetaComputerTypeInput`, and the characters to enter are supplied in a string field named `text`.

A full call appears as a `tool_use` block:

```json
{
  "type": "tool_use",
  "id": "call_12",
  "name": "type",
  "toolset_name": "computer",
  "input": { "text": "Follow-up visit for Biscuit" }
}
```

The word appears twice with different meanings: the block's `type` is "tool_use", while its `name` is "type". Aiko reads the text from `input.text`.